**Q: Our workspace uses a customer-managed key. Which Safety Cases API errors should make me go look at it?**

Watch message reads, the requests that read a flagged message. The clearest sign is a 400 whose `error.details.error_code` is `cmek_key_disabled`, which says your customer-managed key refused the read. Fix the key problem and send the read again.

The less obvious sign is a 503 that won't go away. An occasional 503 just needs a later retry, but when a message read keeps returning 503 in a workspace with a customer-managed key, check that key.

A 400 with `customer_storage_refusal_unattributed` may involve the key too. Either the key or your bucket refused the read, and Anthropic can't tell which, so check both.